**An inherited script that calls an older path**

When Tomás took over operations at a logistics firm, he found a maintenance script that talks to Anthropic through `/v1/organizations/tunnels`. A newer set of paths beginning with `/v1/tunnels` has appeared, and he wonders whether his script is about to stop working or is already obsolete.

The older paths belong to the Admin API. Anthropic's Tunnels API supersedes those Admin API endpoints at `/v1/organizations/tunnels`, but they remain available during a migration window. His script's endpoints are still there for now, and the Tunnels API is their replacement.

Moving over comes with conditions of its own. The Tunnels API is in research preview, it may change without a deprecation period, and it requires this header:

```
anthropic-beta: mcp-tunnels-2026-06-22
```

Tomás plans the migration to the Tunnels API while the Admin API endpoints remain available during the window.